**When network equipment stops a managed MCP server connection before sign-in**

A firewall or secure web gateway can block Claude Desktop's request to an administrator-managed MCP server before sign-in begins. No sign-in window opens, and `main.log` on the device holds the network's HTML block page. Your network team needs that page and a request to allow MCP traffic to the host, after which the user retries sign-in. The user sees "Connection to server failed. You can try again." or, from version 5.1231.0, "Couldn't connect to {server}. Try again later. If it keeps failing, ask your IT admin whether a firewall or proxy is blocking MCP traffic."